**What the next request must contain after an MCP server was added**

A client that rewrites or trims assistant messages before storing them needs care once an MCP connector server has joined a Claude Messages API conversation (beta). The API can skip a second request to the server for its tool list when the history already holds that list. For this to happen, the assistant message goes back unchanged and both beta headers stay on the request: `inline-tools-2026-09-15` and the one `mcp-client` header in use. The stored list that the API relies on is the `mcp_tool_listing` block at the start of the earlier response.